Pop Ups & Forms - Poptin appears in the Claude marketplace in two categories, Marketing and Websites. Its developer tier is Verified. In the marketplace, that label is given to plugins that come from developers whose identity Anthropic has verified. The developer in this case is Poptin, which made the plugin for analyzing and managing Poptin popups and forms.